A user who wants to assert intellectual property rights against an infringer may need a demand letter that matches their enforcement posture, while a user on the other side may need to triage a letter that has arrived. Both situations are covered by a single skill in the IP Legal plugin from the Claude marketplace: send mode produces a draft cease-and-desist letter, and receive mode triages an incoming one. The skill is named `cease-desist`.